**`defaultEnabled` set in two places: which one applies?**

*Claude Code plugin. `plugin.json` says `true`, marketplace entry says `false`. Winner?*

The marketplace entry wins, so the effective value is `false`. Suppose the plugin's manifest, `.claude-plugin/plugin.json`, contains this:

```json
{
  "name": "deploy-tools",
  "defaultEnabled": true
}
```

And the marketplace entry that lists the plugin includes these fields:

```json
{
  "name": "deploy-tools",
  "defaultEnabled": false
}
```

Claude Code takes `defaultEnabled` from the entry and overrides the manifest's setting. The entry's `strict` field, which controls whether the entry may add components to a plugin with its own manifest, plays no part here: the result is identical with `strict` set to `true`, set to `false`, or left unset.